**Q: I assumed that anything an admin drops into org-plugins gets installed for everybody. I deployed one, relaunched Claude Desktop, and nobody has it installed. Is my deployment broken?**

Probably not. Placing a plugin in the system-wide `org-plugins/` directory of Claude Desktop on 3P doesn't install it by default. Installation is controlled by `installationPreference` in the plugin's `.claude-plugin/plugin.json`, and its default value is `"available"`. With that value, whether you wrote it or left the field out, the plugin appears on the **Plugins** page after a relaunch and users install it themselves.

For automatic installation, set the field to `"auto_install"` or `"required"`. If the plugin isn't listed at all, the **MCP servers** section of the diagnostic report says why it is missing.